An address that forwards callers somewhere else is a problem for sandbox management once a Kubernetes installation of self-hosted Claude Managed Agents leaves version 0.16.0 or older. The upgraded dispatcher, the component in charge of sandboxes, won't follow such a redirect. The fix is to give it the server's final address directly, with the dispatcher stopped first so that session files aren't deleted. The setting that holds this address is `ANTHROPIC_BASE_URL`.